**Q: My own plugin sets a custom env var that isn't in our managed `env` or among sec-default's pinned names. It should be allowed, and Bash will see it afterwards, right?**

Yes, as far as Claude Code's sec-default mod goes. A variable that managed `env` does not set and that is not one of the pinned names is a person's plugin's to write. Children the engine starts after the write, including Bash, an MCP server, `$.process.run` and a person's own hook, start from the environment as written. Two caveats apply. Hooks the organization defines start from the environment as it stood before your plugin's writes. A Cowork cloud session also holds plugin writes under its own rule, whether or not sec-default is seated.